**Q: Could somebody paste a short Python script, imports included, that sends a batch to Claude? My fragments don't fit together.**

Here is a whole submission to the Message Batches API with the Anthropic Python SDK. It needs three imports, a client and one `create` call:

```python
import anthropic
from anthropic.types.message_create_params import MessageCreateParamsNonStreaming
from anthropic.types.messages.batch_create_params import Request

client = anthropic.Anthropic()

message_batch = client.messages.batches.create(
    requests=[
        Request(
            custom_id="request-1",
            params=MessageCreateParamsNonStreaming(
                model="claude-opus-5-6",
                max_tokens=16000,
                messages=[{"role": "user", "content": "Summarize climate change impacts"}]
            )
        ),
    ]
)
print(message_batch.id, message_batch.processing_status)
```

The two types come from different modules, so copy both import lines exactly. Add one more `Request` to the list for each additional prompt. Processing is asynchronous, so keep `message_batch.id` for polling and for retrieving results afterwards.